While reviewing permissions, a cloud administrator at a retailer asks what her Claude apps gateway needs from AWS so that developers' token counts work. The gateway sends the team's Claude Code requests to Amazon Bedrock, and she is preparing an upgrade.

The method changed in Claude Code 2.1.295. Token counts behind a Claude apps gateway on Amazon Bedrock used to come from a one-token model request. As of that release, the gateway gets them from AWS's CountTokens API instead. Claude Code uses these counts for the `/context` command and for large file reads.

The new route requires one permission, which she has to grant before the gateway can use the API:

```
bedrock:CountTokens
```